# Troubleshooting Claude for Government admin API keys

An admin API key lets a script read a Claude for Government organization's audit events through the Compliance API, its usage reports through the Analytics API, or both.

## One API works and the other returns 403

A key that reads only one of the two APIs gets a 403 error from the other. A key created with just **Compliance activity feed**, for example, is refused by the Analytics API. Create a new key with the needed choices selected under **This key can read**.

## A key that worked now returns 401

A revoked key returns a 401 error on the next request, because revoking takes effect immediately. There are several ways that a key gets revoked:

- An Owner, Primary Owner, or tenant administrator revoked it. These roles can revoke any of the organization's keys, by clicking **Revoke** in the key's row under **Settings > Admin API keys** in the organization admin portal and confirming with **Revoke** in the dialog.
- Anthropic revoked it. Anthropic can revoke a key created in either the organization or the tenant admin portal, such as one that has leaked.
- The organization was deactivated, which revokes all of its keys. If Anthropic reactivates the organization, new keys must be created.

Revoking can't be undone, so the fix in each case is a new key.

## The key was lost

The full key is displayed only once, at creation. In the organization admin portal, go to **Settings > Admin API keys**, select the read choices, enter a name, click **Create key**, copy and safely store the key, and click **Done**. Then revoke the lost key.